Conversations with Claude, files a user has uploaded and usage patterns can all appear in data that a university obtains from Claude for Education. This access is off by default and becomes available only after the organization's designated Primary Owner asks Anthropic support to enable it. The capability involved is called Primary Owner Data Exports.